**I've just joined a close team and someone mentioned a roll-forward skill in Anthropic's month-end-closer plugin. When would I use it, and what do I have to give it?**

Its stated uses are month-end close packages and audit support. The skill, which sits in the month-end-closer plugin of Anthropic's anthropics/financial-services repository on GitHub, works from three inputs: an account, an entity and a period. An account group can take the place of a single account. From those, the skill has Claude produce a roll-forward, which is a schedule for a balance-sheet account that ties the beginning balance to the ending balance. Per the repository's README, outputs of these agents are staged for human sign-off, and you remain responsible for verifying them.